A sales director asks how much three account managers spend by working with Claude inside Slack. The administrator has their claude.ai account identifiers ready to paste into the query.

Those are the wrong identifiers. In the Claude API's legacy `GET /v1/organizations/analytics/cost_report` endpoint (Claude Enterprise plan, API key with the `read:analytics` scope), the `claude_tag_user_ids[]` filter covers Claude Tag, meaning Claude in Slack, and takes Slack user IDs such as `U0123ABCDEF`:

```
GET /v1/organizations/analytics/cost_report?starting_at=2026-03-01T00:00:00Z&claude_tag_user_ids[]=U0123ABCDEF&group_by[]=claude_tag_user_id
```

Grouping by `claude_tag_user_id` returns a value per person, but it can't be combined with `group_by[]=rbac_group_id` or the `rbac_group_ids[]` filter. Usage outside Claude Tag never matches the filter, and neither does Claude Tag usage that isn't attributed to a single user. A new integration belongs on `GET /v1/organizations/analytics/cost`.